**Rollout checklist: the first days after Access Transparency is enabled**

Access Transparency, available to eligible customers, writes an `anthropic_access` activity to the Compliance API Activity Feed each time an Anthropic employee views covered content. Work through these items once it is enabled for your organization or workspace.

1. **Write down the enablement date.** Reliable coverage starts there. Content that was already inside your retention window might still produce events when accessed, but Anthropic makes no coverage guarantee for anything written before enablement.
2. **Allow for the start-up delay.** Up to 2 hours can pass between enabling the feature and your content being covered.
3. **List the routes your traffic takes.** A surface is "covered" when human access to its content generates `anthropic_access` events. Four surfaces qualify: the Claude API (`api.anthropic.com`), Claude Code using an API key, Claude Platform on AWS, and Claude Models on Google Cloud (Anthropic managed).
4. **Mark the cloud routes that produce nothing.** Amazon Bedrock and Claude Models on Google Cloud (Google managed) are operated by partners, so refer to those platforms' own transparency controls. On Microsoft Foundry, Access Transparency is not available.
5. **Set expectations about speed.** Both `anthropic_access` events and `cmek_preserve` events, which record content kept past the standard retention window, are delivered within 2 business days of the action they describe. The `accessed_at` value on a newly visible event can therefore be up to 2 business days old. Do not build real-time alerting on this feed.
6. **Interpret early silence carefully.** A feed with no entries on the first afternoon may simply not have received events yet, given the delivery window in item 5.